**Same vendor, same account: why wouldn't the key my scripts use for Linear's REST API also work for `mcp.linear.app`?**

MCP auth and REST API auth are different systems, even when one company runs both. Hosted MCP (Model Context Protocol) servers such as `mcp.linear.app` and `mcp.notion.com` typically require OAuth bearer tokens and don't take the service's native API keys. In Claude Managed Agents, suppose the agent declares this server:

```json
{ "type": "url", "name": "linear", "url": "https://mcp.linear.app/mcp" }
```

The credential that you store for that URL in a vault, the credential store attached to the session through `vault_ids`, typically has to be an OAuth bearer token. An invalid credential doesn't stop the session from being created, and the failure shows up as a `session.error` event.